A finance controller at a publishing house once got stuck in a subscription that rolled over for another year before anyone noticed. She wants the next agreement screened for similar traps.

The /review-contract skill in the legal plugin of Anthropic's knowledge-work-plugins repository lists five common term and termination issues. Hers is among them: auto-renewal with a short notice window, for example 30-day notice for an annual renewal. The others are long initial terms with no termination for convenience, no cure period for termination for cause, inadequate transition assistance provisions, and survival clauses that effectively extend the agreement indefinitely. Her legal team can submit the contract for Claude to analyze with this command:

```
/review-contract <contract file or URL>
```

The resulting analysis is not legal advice and should be reviewed by qualified legal professionals before it is relied upon.